`invalid_request_error` is the error type behind HTTP 400 on the Claude API, and some of its cases come from parameter validation. One is a `max_tokens` value that exceeds the limit of the model named in the request. Another is a tool definition with an invalid schema. Neither is retryable: the first needs a `max_tokens` within what the model allows, and the second needs a corrected tool schema before the request is sent again.